**A `context_management` value that combines clearing and compaction (Claude API beta, Python)**

`context_management` holds an `"edits"` array, and the Claude Cookbook (March 20, 2026) filled it with two entries. The first clears old tool results, triggering at 200,000 input tokens, keeping 6 tool uses, clearing at least 30,000 tokens and sparing the memory tool. The second compacts the conversation into a summary at 180,000 input tokens.

```python
context_management={
    "edits": [
        {
            "type": "clear_tool_uses_20250919",
            "trigger": {"type": "input_tokens", "value": 200_000},
            "keep": {"type": "tool_uses", "value": 6},
            "clear_at_least": {"type": "input_tokens", "value": 30_000},
            "exclude_tools": ["memory"],
        },
        {
            "type": "compact_20260112",
            "trigger": {"type": "input_tokens", "value": 180_000},
        },
    ],
}
```

The values were chosen for demo visibility and are not a production recommendation. The request used the betas `context-management-2025-06-27` and `compact-2026-01-12`.